Claude for Legal accepts new connectors through pull requests to the anthropics/claude-for-legal repository. As CONNECTORS.md describes it, the provider first publishes its MCP (Model Context Protocol) server and documents its tools, auth flow and data coverage. Next it opens a pull request that adds the server to the relevant plugin's `.mcp.json`, giving the URL, the auth method and a one-line description of what the server gives Claude. The submission also includes a note on which practice areas or plugins the connector is most useful for.